# How to run the orchestration mode example on a repository (Python, Claude API)

Orchestration mode is a session-level switch that you build yourself on the Claude API. While it is on, the model scouts each substantive task and then fans the work out to parallel subagents by default. Anthropic's single-file Python example implements it with `claude-opus-5-6`, effort `xhigh`, a bash tool and a tool named Workflow that launches the subagents. It depends on mid-conversation system messages, so it needs a model and platform that support them.

**1. Choose a place you can afford to expose.** The commands that the model writes are executed by the example's bash tool directly on your machine, without a sandbox. During fan-out, several such agents are active in parallel. Pick a directory and an environment you are comfortable handing over, and add sandboxing before you take the code past local experimentation.

**2. Change into the working directory.** Launch the script from the directory the agents should work in. For a code review, that is the root of the repository.

**3. Pass the task as the first argument.**

```bash
python orchestration_mode.py "Review this repository for flaky tests and propose fixes."
```

The entry point reads the quoted string from `sys.argv[1]`. When you omit it, the script falls back to a built-in task: "Explore the current directory, then give a thorough review: what it does, code-quality issues, and concrete improvements."

**4. Watch for three stages.** With the mode on, `claude-opus-5-6` should first look around with a few bash commands, then call Workflow without being told to, and finally combine the subagents' reports into one answer.

Leave the `DOC_TEST_MODE` environment variable unset, because setting it caps the loops to a single turn. A single request can spawn many subagent conversations, which multiplies token usage.